Five small workers make up an invoice-parsing product, and all of them live in the Kubernetes namespace `inference`, each under its own service account. The developer would like one entry that lets the whole group call the Claude API.

In Workload Identity Federation (WIF) on Claude Platform, a federation rule matches a token's `sub` claim through `subject_prefix`, and a trailing `*` makes it a prefix match. A namespace-wide match looks like this:

```json
"match": {
  "subject_prefix": "system:serviceaccount:inference:*",
  "audience": "https://api.anthropic.com"
}
```

That loosening is right only if every Kubernetes service account in the namespace should map to the same Anthropic service account. If a test job or an unrelated tool in `inference` shouldn't get that identity, the wildcard is too broad. The value should be as specific as the workload allows, such as the full `system:serviceaccount:inference:inference-worker`.